`<frontend_aesthetics>` tags wrap a brief system-prompt directive against the generic look that users call "AI slop." It works well for Claude Sonnet 5 alongside concrete specs or model-proposed options. The frontend-design skill in the anthropics/claude-code GitHub repository goes deeper.

```text
<frontend_aesthetics>
NEVER use generic AI-generated aesthetics like overused font families (Inter, Roboto, Arial, system fonts), cliched color schemes (particularly purple gradients on white or dark backgrounds), predictable layouts and component patterns, and cookie-cutter design that lacks context-specific character. Use unique fonts, cohesive colors and themes, and animations for effects and micro-interactions.
</frontend_aesthetics>
```